A bookkeeper named Tobias wants Claude to carry out a multi-step job instead of just answering a question. He keeps looking for a separate screen to launch it from, and he notices that his message box shows two options, **Chat** and **Cowork**.

He is already in the right place. On accounts where Chat and Cowork appear as separate options (the legacy setup), a Claude Cowork session starts from the same message box as a chat:

1. Go to claude.ai/new or open Claude Desktop.
2. Select **Cowork** in the message box.
3. Describe the outcome in everyday language, such as "draft a summary of these invoices."
4. Send the message, which starts the session.

Claude then works through the steps toward that outcome. These instructions hold only where the message box offers Chat and Cowork separately.